**Tests for behaviour changes in anthropic-sdk-ruby**

The anthropic-sdk-ruby CLAUDE.md requires a behaviour change to come with a test that fails before the change and passes after it, which is worth saying in the PR. When code is shared, the test also covers the beta twin. The guide warns about vacuous cases: a lookup table was once mostly deleted under a "covering" test that stayed green because its inputs took a default path. It also distinguishes two forms:

```ruby
assert_pattern { actual => ^expected }  # compares
actual => expected                      # merely binds
```